**Decision guide: finding things in Cognee Memory**

Cognee Memory, a plugin for Claude Code, offers several routes to stored information. The right one depends on where the information lives and what kind of question is being asked.

**The information is in session memory.** No explicit step is needed. The plugin searches session memory automatically on every prompt by means of hooks, which run on events in Claude Code.

**The information is in the permanent knowledge graph.** Use the cognee-search skill explicitly. Searching the permanent graph and running a search filtered by category are among the tasks it is meant for.

**Relevant context may be in stored knowledge or in indexed code.** The cognee-recall component searches Cognee memory, which covers both the permanent knowledge graph and the code graph of an indexed repository. It can narrow its search by data category: user, project or agent.

**The question is about the structure of code.** Turn to cognee-code. It indexes a repository into Cognee's code graph and queries that graph deterministically for callers, impact analysis, paths and endpoints. A request such as "index this repo" also belongs to this component.

**A filtered search will be wanted later.** Choose the category at the time of storage. When cognee-remember writes data permanently to the knowledge graph, it accepts user, project or agent as the data category and tags the data with the matching `node_set` for filtered retrieval.